**Q: Writing enums for the rule-updated event. Values for action, mode, protocol?**

The `ccr_agent_proxy_rule_updated` activity in the Claude Compliance API (`GET /v1/compliance/activities`) reports all three for the agent proxy rule, which decides what happens to a session's matching outbound requests:

| Field | Meaning | Values |
|---|---|---|
| `action` | What the rule does with a matching request | `"allow"`, `"deny"`, `"require_approval"`, `"unspecified"` |
| `mode` | Whether the rule is enforced, only observed, or switched off | `"disabled"`, `"enforce"`, `"shadow"`, `"unspecified"` |
| `protocol` | The kind of connection the rule applies to | `"http"`, `"mysql"`, `"postgres"`, `"ssh"`, `"tcp"`, `"unspecified"` |

Include `"unspecified"` in each of your three enums, since every field can return it. Read `action` and `mode` together, because a `"deny"` rule can be in `"disabled"` mode.